Egress restrictions and limited directory mounts are two controls that cap what a compromised tool execution can do in a self-hosted Claude Managed Agents sandbox (beta). Egress means outbound network traffic, and your VPC and firewall rules determine it. Allow traffic only to the endpoints your tools require, because without restrictions a compromised execution can reach arbitrary external hosts. On the filesystem side, mount only the directories your tools need.